**Q: I see `TodoStats/inconsistent-counts` failing in the Verifiable React sample. That's a bug someone forgot to fix, I assume?**

It is intentional. In Verifiable React, the todo app in Anthropic's anthropics/cwc-workshops repository, `TodoStats/inconsistent-counts` is a probe fixture, an adversarial edge case, and it is designed to fail. Its purpose, per the README, is to prove that the framework "catches lies, not just confirms truths."

The sample deliberately demonstrates a second probe too. `todos.feature/whitespace-submit` drives the real form with whitespace and asserts that the count did not change. The README describes this one as a behavioral probe at the feature surface.